**Q: I figured the people on a spend limit increase request would be plain user ID strings, so I'd have to look up names separately. Is that what the Claude API returns?**

The example response shows more than an ID. For `GET /v1/organizations/spend_limit_increase_requests`, both `actor` and `resolved_by` on a request appear as objects of the same shape, with `type` set to `"user_actor"` and four other fields: `deleted`, `email_address`, `name` and `user_id`.

```json
{
  "deleted": true,
  "email_address": "email_address",
  "name": "name",
  "type": "user_actor",
  "user_id": "user_01WxYzAbCdEfGhJkMnPqRsTu"
}
```

So the name and email address sit alongside the `user_...` ID in that example. The `user_id` has the same tagged form that the endpoint's `actor_ids[]` filter accepts.